A craft brewery has an agent that keeps tap lists current across its bars. Before each release, the developer opens the agent's definition, then every environment, then every vault, and compares them by eye with Anthropic's security recommendations. She keeps losing her place.

Claude Code can make that comparison. The Claude API skill that ships with Claude Code includes a command that audits an agent on Claude Managed Agents (beta), its environments, and its credential vaults against Anthropic's guide to securing a Managed Agents deployment:

```text
/claude-api managed-agents-secure
```

Two preparations come before running it. She updates Claude Code, and she sets up the `ant` CLI for the workspace that the tap-list agent belongs to. One run then covers the three kinds of resource that she had been checking separately.